# Troubleshooting: an idle plugin never shows under "Not used recently" in Claude Code

**Symptom.** A plugin has sat idle for weeks, yet the **Installed** tab of the `/plugin` panel in Claude Code doesn't list it under the **Not used recently** header.

**Check the thresholds.** The header applies to an enabled marketplace plugin that you installed yourself. It moves there only after at least 14 days and 10 sessions without use, so a plugin that has been idle for a month across five sessions doesn't qualify yet. The plugin's details show a last-used time that you can compare against.

**Check organization policy.** If your organization sets `strictKnownMarketplaces`, Claude Code shows neither the header nor the last-used time.

**Check for an exemption.** Some plugins are never placed under the header:

- those loaded with `--plugin-dir` or from a skills directory
- those enabled through managed settings or mounted from a seed directory
- those you marked as favorites
- those that include a theme, output style, monitor, or workflow, since these are in use without a tracked invocation

**Check for a language server.** An LSP plugin supplies a language server, and it may be working without your calling it. The server counts as used whenever it delivers diagnostics or answers a code navigation request, so the plugin isn't listed as unused while its server is active in your sessions.

**Look from another angle.** Run `/doctor` at the Claude Code prompt. Its checkup lists each user-installed skill, MCP server, and plugin, and it recommends disabling the ones that were not used.